`transparency_log_leaf_index` is absent, rather than `null`, on an Access Transparency event that has no leaf in the transparency log (beta), though a robust verifier handles both forms identically. The Compliance API Activity Feed omits it in two cases only. Either the organization was not enrolled in Access Transparency (before enrollment, or between an un-enrollment and a re-enrollment), or the event was recorded before the log was created. The second case covers the earlier history of organizations that enrolled before the transparency log was introduced.